**Configuration audit: three findings in a research agent's compaction setup**

The audited agent uses the Python SDK with Claude Haiku 5.5 and threshold compaction, the Messages API beta (`compact-2026-01-12`) that condenses older context into a `compaction` block at a token threshold. Its edit and handler were drafted like this:

```python
edit = {
    "type": "compact_20260112",
    "trigger": {"type": "input_tokens", "value": 30000},
    "instructions": "List the sources read and the open questions.",
    "pause_after_compaction": True,
}

if response.stop_reason == "compaction":
    messages = [{"role": "assistant", "content": response.content}]
```

**Finding 1: the threshold is out of range.** `value` must be 50,000 tokens or more, so 30,000 is not permitted. Raise it, or remove `trigger` to get the default of 150,000. Switching to another unit is not an option, since `input_tokens` is the only supported type.

**Finding 2: reasoning will not reach the summary.** Claude Haiku 5.5 belongs to the group of models that, given custom `instructions`, summarize only the visible conversation. The other members are Claude Fable 5.2 and 5.1, Mythos 5.2 and 5.1, Opus 5.6 and 5.5, and Sonnet 5.6 and 5.5. An open question noted solely in an earlier thinking block would be lost. Where those details matter, delete `instructions` and run on the default prompt.

**Finding 3: the handler trusts the stop reason.** It fails in two directions. It never fires when safeguards block the summary, because the stop reason is then `refusal`; checking the response content for a `compaction` block detects all pauses. It also overwrites `messages` without inspecting the block. The API pauses even when it writes no summary, leaving `content` as `None` in Python (`null` in general, `nil` in Ruby, `Optional.empty()` in Java, `""` in Go's `Content`). The agent must then continue from its original messages.